Each build of a Claude Enterprise MCP tunnel image that contains your forward proxy's certificate authority (CA) needs a verified digest as its base, the platform of your nodes or host, your own registry, and a fresh tag such as `<chart-version>-1`. Build only the images that your inspection choice requires. For the client image, those values go into `docker build` followed by `docker push`, and `tunnel-gateway` follows the same pattern with `<gateway-digest>`:

```bash
docker build --platform linux/amd64 --build-arg IMAGE=us-docker.pkg.dev/anthropic-public-registry/images/tunnel-client@<client-digest> \
  -t registry.example.corp/tunnel-client:<chart-version>-1 . &&
  docker push registry.example.corp/tunnel-client:<chart-version>-1
```